`AnthropicOkHttpClient` in the Java SDK reaches Claude Platform on AWS when its builder is given an AWS backend. The backend class is `com.anthropic.aws.backends.AwsBackend`. The project needs the `com.anthropic:anthropic-java-aws` artifact next to `anthropic-java`, and the two must be at the same version.

```java
import com.anthropic.aws.backends.AwsBackend;
```

```java
AnthropicOkHttpClient.builder().backend(AwsBackend.fromEnv()).build()
```